**Q: Most turns in my Claude chat app are trivial, but a few need real reasoning. Can I turn the model up for just those without losing my prompt cache?**

Yes, the feature to look at is per-message effort. Effort sets how many tokens Claude spends on thinking, text and tool calls, and the per-message form lets it vary between user turns while keeping the cached prefix, the earlier part of the conversation that prompt caching reuses. Routine turns stay at a lower level, and you raise effort only for the hard ones.

Before building on it, check Anthropic's per-message effort documentation for when a change takes effect and what restrictions apply. Settings that turn thinking off, for instance, may not combine with it.